**I'm new to this. If I want a Claude agent in Notion to make a slide deck or a PDF, do I have to teach it how first?**

Notion has already loaded skills for those formats. A skill, as Notion product manager Eric Liu describes it, is mostly about how an agent does a piece of work. Liu told Anthropic that Claude has a lot of great skills, so Notion preloaded the publicly available ones for making PowerPoints, PDFs and docs. This applies to the Claude agents in Notion's External Agents feature, which is built on Claude Managed Agents, Anthropic's APIs for building and deploying agents at scale.